**The corporate relay objects to one field**

A brewery group points its self-hosted Claude Managed Agents server at the parent company's gateway, which accepts the same requests as the Claude API. The server keeps the default `anthropic` provider, and `ANTHROPIC_BASE_URL` holds the gateway's address. No turn of the production planning agent ever completes, and the gateway's logs show it refusing a fallback-related part of each request. The developer starts sketching a small proxy to strip it out.

A setting does that job. A gateway named in `ANTHROPIC_BASE_URL` might reject the server-side fallback field or header. If every turn fails for that reason, set `inference.model_fallback` to `false` in the server's settings file:

```yaml
inference:
  model_fallback: false
```

Restart the servers afterward. This fix addresses that one cause, so confirm first that the fallback field or header is what the gateway rejects.